"Another one like that, but harder," types the host of a pub trivia night into a question generator. Claude has no earlier question to compare with, because the app sent only that one sentence.

The Claude Messages API is stateless by default, so nothing from the earlier call carries over. A follow-up request must list the earlier turns in `messages`, then the previous response's `content`, unchanged, as an `assistant` message, and finally the new `user` message. In the Python SDK:

```python
messages = [{"role": "user", "content": "Write a geography trivia question."}]
first = anthropic.Anthropic().messages.create(
    model="claude-opus-5-6", max_tokens=1024, messages=messages
)

messages.append({"role": "assistant", "content": first.content})
messages.append({"role": "user", "content": "Another one like that, but harder."})
second = anthropic.Anthropic().messages.create(
    model="claude-opus-5-6", max_tokens=1024, messages=messages
)
```

Each further round repeats the two appends. Message threads, in beta, can hold the conversation on the API side, but the application still keeps the full history.